**Q: I never published a Server Card, so my `/server-card` path returns 404. Is the MCP Inspector going to flag my server as broken?**

It won't. A Server Card, the static JSON description of a remote MCP server, is optional. The MCP Inspector web client (2.21.0 and later) treats a `400`, `404`, `405`, `406` or `410` response as a server that doesn't publish one, and the Server Card section of **Connection Info** shows that neutrally, never as a warning.

Two situations do appear as errors: a response with any other status, and a card that fails validation. Your `404` is among the five neutral codes, so it produces neither a warning nor an error there.